Storing chat history without a database is possible when a Claude Managed Agents session already holds it. Reading `GET /v1/sessions/{id}/events` returns the transcript, the tail of the session's server-sent event (SSE) stream supplies live tokens, and a single httpOnly cookie with the session id is what the browser holds. A thin proxy, the sole server code on the streaming path, stops the API key from reaching the browser. This design, which also omits any chat framework, belongs to the road trip planner quickstart in `anthropics/claude-quickstarts`.